**`rbac_group_id` path parameter**

`rbac_group_id` is the string path parameter of the Claude API's Update RBAC Group endpoint. It holds the ID of the RBAC Group whose name is being changed, and it fills the last segment of the URL:

```
POST /v1/organizations/rbac_groups/{rbac_group_id}
```

An ID looks like `rbac_group_012rppKaSVsmTo6NqRDXQXNF`. The endpoint is available to Claude Enterprise organizations only, and the ID should not point to a group provisioned by an identity provider (source type `"scim"`), because the API cannot modify such a group.